**Q: Quick one: folder move event, was it the owner who did it?**

Check `moved_by_owner` on the `claude_artifact_folder_moved` activity, which the Compliance API returns from `GET /v1/compliance/activities` when a folder for Claude artifacts is moved into, out of or between other folders. The value is true when the person who moved the folder was its owner, and false when somebody else moved it.

Both kinds of move are logged under the same activity type, so this boolean is what separates them. It is an optional field that can be null, so compare it explicitly with true or false instead of reading a missing value as a move by someone else.

```json
{
  "type": "claude_artifact_folder_moved",
  "claude_artifact_folder_id": "cfld_...",
  "moved_by_owner": false
}
```